**Writing `sshHostAllowlist` entries**

`sshHostAllowlist`, the Claude Desktop on 3P (third-party) key that turns on SSH sessions in Code for listed hosts, accepts a hostname or a wildcard in each entry. The wildcard `*.corp.example.com` also matches `corp.example.com`. For a host that has an alias in `~/.ssh/config`, list its `HostName` and not the alias. Jump hosts must be added too. Removing a host ends its sessions and terminals within minutes.

```json
["*.corp.example.com"]
```